# Worked example: laying out a testing plugin for Claude Code

Suppose an author builds a Claude Code plugin for testing and follows the plugin-structure skill from Anthropic's plugin-dev plugin, which recommends grouping related commands, agents and skills together.

The author creates `.claude-plugin/plugin.json`, the manifest that Claude Code reads when the plugin is enabled. Three components come next, each with a kebab-case (lowercase, hyphenated) name. `commands/run-tests.md` becomes the slash command `/run-tests`, since a command takes its file's name. `agents/test-generator.md` is named for its role, and `skills/api-testing/` holds a `SKILL.md`. Claude Code finds all three by scanning `commands/` and `agents/` for `.md` files and `skills/` for subdirectories containing `SKILL.md`. A custom path in `plugin.json` would supplement these directories, and the defaults would still load.

A hook, or event handler, follows. Claude Code loads hooks from `hooks/hooks.json` or the manifest, just as it loads MCP servers from `.mcp.json` or the manifest. The author copies the skill's example, placing the script in `hooks/scripts/`:

```json
{
  "PreToolUse": [{
    "matcher": "Write|Edit",
    "hooks": [{
      "type": "command",
      "command": "bash ${CLAUDE_PLUGIN_ROOT}/hooks/scripts/validate.sh",
      "timeout": 30
    }]
  }]
}
```

The `${CLAUDE_PLUGIN_ROOT}` environment variable is there because install locations vary with the method (marketplace, local, npm), the operating system and user preferences. It also belongs in MCP server command arguments, script execution references and resource file paths.

Last, the author splits `scripts/` into subdirectories by purpose and writes README files: one at the root for purpose and usage, others in component directories for specific guidance, and others in script directories for usage and requirements.